An auction platform generates lot descriptions while bidders wait, and its calls began failing at the end of November 2026. The developer suspects that Claude Opus 4.8 was shut down. The failing requests combine `claude-opus-4-8` with `speed: "fast"`.

The model is still available. What Anthropic removed, on November 30, 2026, was fast mode for Claude Opus 4.8, so requests with that combination return an error. There are two fixes:

- To stay on Claude Opus 4.8, remove `speed` from the requests to that model.
- To keep fast mode, migrate to Claude Opus 5.5 and leave `speed: "fast"` in place.

One more spot deserves a look. If the platform's fast mode requests can fall back to Claude Opus 4.8, the developer should check that model's fallback entry. The Fallback with fast mode guidance says what to set for `speed` with server-side fallback and with the SDK middleware.